Hours, and sometimes minutes, now separate the discovery of a vulnerability from its exploitation, where the gap used to be weeks. AI is the cause, because it has sped up attackers, and the result is an exploitable time gap that human-led workflows cannot close on their own. This argument is made in the claude.com case study about Kai, a cybersecurity company that uses Claude for autonomous defense.